**Pre-resize or rescale: aligning Claude's output with an image file**

Pre-resizing and rescaling solve one problem: Claude reports pixel positions in the image after it has been resized to the model's native resolution, not in the upload. Pre-resizing means shrinking the image to that size before sending it, so coordinates map one-to-one onto the copy in hand; it is the most reliable approach. Rescaling means converting the returned values afterward, for cases where the upload can't be resized first. Any image that Claude would resize requires one of the two.